**Aren't Claude Platform API keys always tied to a single workspace? A colleague says hers works across several.**

Your colleague can be right. A Developer API key on Claude Platform has one of two scopes: a single workspace, or the organization.

A key scoped to a workspace behaves the way you describe, and it can only access resources within that workspace. A key scoped to the organization has no single workspace attached, so the caller chooses one by sending a workspace ID header on each Claude API request. Workspace IDs start with `wrkspc_`, for example `wrkspc_01JwQvzr7rXLA5AGx3HKfFUJ`. A key that reaches several workspaces is organization-scoped, and the code using it has to name the workspace on every request.